**Q: I only want Claude to look at PRs that touch a few important files. Am I right that an ordinary path filter on the trigger is all it takes?**

Yes, that is how the Claude Code Action solutions guide does it. Its solution for reviewing only specific file paths adds a `paths:` filter under the `pull_request` trigger, so the workflow triggers only when matching files change:

```yaml
on:
  pull_request:
    types: [opened, synchronize]
    paths:
      - "src/auth/**"
      - "src/api/**"
      - "config/security.yml"
```

The three paths are the example's samples, standing for critical files in a repository. The guide pairs the filter with a custom prompt that emphasizes security for sensitive areas, and it calls the pattern useful for compliance or security reviews. Its expected output is a security-focused review when critical files are modified.